Does a given Claude model support context management? The Claude Models API answers through one flag on the model's record, `capabilities.context_management.supported`. Code that goes deeper has to be more careful, because the entry `compact_20260112` under `context_management` may come back as `None`. With the Anthropic Python SDK, a function can confirm that both `capabilities` and this entry hold values before anything uses them:

```python
def has_compact_entry(m):
    caps = m.capabilities
    if not caps:
        return False
    return caps.context_management.compact_20260112 is not None
```

The argument `m` is a model object from `client.models.retrieve` or `client.models.list`.